Tool use triggering, meaning how readily a model decides to call a tool, differs between Sonnet versions. By default Claude Sonnet 5 reaches for tools and runs self-verification loops more readily than Claude Sonnet 4.6. Turning thinking off changes the picture:

```text
thinking: {type: "disabled"}
```

In that mode Claude Sonnet 5 is less likely to use tools or consider searching. A workload that depends on tool calls with thinking disabled needs an explicit nudge in the system prompt.